**When `proxyjump` lines can be left out of a Claude Desktop allowlist**

While gathering jump hosts (bastions) for Claude Desktop's `sshHostAllowlist`, you may ignore the `proxyjump` lines that `ssh -G` prints in just one situation: the app's built-in SSH client handles all connections on that device. Listing the jump host changes nothing there, because the built-in client rejects every `ProxyJump` whether or not it is listed. A device is in this situation when, for example, `sshTransport` is set to `builtin`.